**Output that sounds different through a screen reader**

Grace is a backend developer who uses Claude Code in screen reader mode. After an update she noticed that new lines arrived with different timing, and she preferred how her reader handled them before.

The difference comes from Claude Code 2.1.287 (October 1, 2026). Earlier, screen reader mode paused with the cursor at the start of a line before writing new or changed text there. That release removed the pause, so new or changed lines were written without it.

The earlier behavior can be brought back. To restore the pause, Grace sets:

```
CLAUDE_AX_PREPARK_MS=50
```

Her teammate, who also uses screen reader mode and is content with the new timing, sets nothing and keeps the default that 2.1.287 introduced, with no pause before the line is written.